**The `academy_enrollment` object**

In the Admin API on Claude Platform, an `academy_enrollment` object describes one member's enrollment in one Claude Academy course. It has nine top-level fields, and its times are in UTC. A member never has more than one enrollment per course.

```json
{
  "type": "academy_enrollment",
  "id": "acen_01JABCDEFGHXYZ",
  "actor": {
    "type": "user_actor",
    "user_id": "user_01J3K4L5M6N7P8",
    "email_address": "sam@example.com"
  },
  "course_id": "acco_tk9do23ky8ac",
  "course_title": "Claude Code 101",
  "status": {
    "type": "in_progress"
  },
  "created_at": "2026-10-03T16:20:00Z",
  "updated_at": "2026-10-04T09:12:30.500000Z",
  "badge_issued_at": null
}
```

This example shows a course that the member hasn't completed.